**I just need to lower one workspace's limit for one model, once. Must I write a script against the Admin API?**

A script isn't necessary. Workspace rate limits can be edited by hand in the Claude Console. Open the Rate limits page at `platform.claude.com/spending/rate-limits`, pick the workspace in the **Workspace** dropdown menu, and click **Edit** beside the model you want to change.

The programmatic route is the Set Workspace Rate Limits endpoint of the Rate Limits API, which needs Admin API credentials. It fits cases where provisioning automation should set and clear each workspace's limits from code. For a single adjustment like yours, the Console page does the job.